Priya, a backend developer, spent an afternoon tuning database credentials and feature switches in a `.env` file that exists only inside one task's isolated copy of her repository. The task is finished, everything is committed, and she wants it out of her sidebar.

She is working in the Code tab of Claude Desktop, in a session (one conversation with its own chat history) that runs in a Git worktree, an isolated copy of the project. Archiving such a session can lose work in its worktree. Files that Git ignores, such as `.env`, don't count as changes, so Desktop can delete the worktree even though her tuned file is still inside.

Priya should copy `.env` to a folder outside the worktree before the session is archived. Then she can hover over the session in the sidebar, open its menu, and select **Archive**.